The `clear_tool_uses_20250919` strategy waits for a threshold. Once conversation context grows beyond the value the developer configured, the Claude API begins clearing tool results automatically, oldest first and in chronological order. Nothing vanishes silently: every cleared result is swapped for placeholder text that tells Claude the result was removed. The strategy is part of context editing, which is in beta and needs the `context-management-2025-06-27` header.